**I'm writing a parser for the List Memories response from the Claude API. Can I treat everything in `data` as a memory, and is it sorted by path?**

Neither assumption is safe. In the beta List Memories endpoint (`GET /v1/memory_stores/{memory_store_id}/memories`), the `data` array holds one page of results, and an item can be one of two kinds. It is either a `memory` object, which is a text document at a path in the memory store, or, when the request set `depth`, a `memory_prefix` rollup marker that stands for deeper memories. Check each item's `type`, which is `"memory"` or `"memory_prefix"`, before you read an `id`, because markers don't have one.

As for ordering, items come back in a stable, server-defined order. If you need them arranged by `path`, sort them in your own code.